**One document to know, one routine to run**

Aisha leads a small mobile team. She keeps two text files that she pastes into Claude Code by hand: a guide to how the team designs API endpoints, and the steps for shipping a build.

Both can become skills, which in Claude Code are markdown files holding knowledge, workflows or instructions. Skills come in two kinds. A reference skill provides knowledge that Claude uses throughout the session, and an API style guide is a typical case. An action skill tells Claude to do something specific, such as `/deploy`, which runs a deployment workflow.

Aisha saves the endpoint guide as a reference skill, so Claude can draw on it while writing code. She saves the shipping steps as an action skill and starts them by typing:

```
/deploy
```